`initial_events` is the Python spelling of the field that seeds a Claude Managed Agents (beta) session with events at creation. The Java and PHP SDKs write it as `initialEvents`. The C# and Go SDKs write it as `InitialEvents`, and in those two languages the `agent` field of the create request is capitalized as well, becoming `Agent`.